**Aren't the original Claude 4 models only deprecated?**

*Last I checked, in spring 2026, Claude Sonnet 4 and Claude Opus 4 were marked deprecated but answered requests fine. Still true?*

No, that window has closed. Anthropic deprecated both models on April 14, 2026, then retired them together on the Claude API on June 15, 2026. A deprecated model keeps working until its retirement date, which explains what you saw, but requests to a retired model fail. Each one has its own recommended replacement:

| Retired model | ID | Replacement |
| --- | --- | --- |
| Claude Sonnet 4 | `claude-sonnet-4-20250514` | `claude-sonnet-5-5` |
| Claude Opus 4 | `claude-opus-4-20250514` | `claude-opus-4-8` |